Test cases, the runner that executes them and the grader that scores them are each inspected before hill-climbing on a Claude-powered app begins. For a homegrown eval this is the first such inspection, because an eval not made by `/claude-api build-eval` has not had these checks. The review of all three parts is the eval audit, which `/claude-api hillclimb` runs in Step 0, once the eval command and its output are known.